A public library's "ask a question" widget is meant to show the pages behind each answer. Its event handler treats an opening event as an empty shell and collects content only from later increments, so the list never fills.

That habit suits text blocks, but the results of Claude's web search tool arrive differently. In Anthropic's Messages API streaming example on Claude Opus 5.6, the `web_search_tool_result` block delivers its results in the `content` array of its `content_block_start` event. No `content_block_delta` events follow for that block, and `content_block_stop` comes next. A Python handler that receives each event's `data` as a parsed dictionary can read them there:

```python
def handle(data):
    if data["type"] == "content_block_start":
        block = data["content_block"]
        if block["type"] == "web_search_tool_result":
            for result in block["content"]:
                print(result["title"], result["url"])
```

In that example the results block has `index` 2, directly after the `server_tool_use` search call at index 1.